`delete` and `rename` both accept directories in the Claude API memory tool, with one exception: the root directory `/memories`, under which all memory files live. The tool description given to Claude says it cannot delete or rename that directory. Your handler, the application code that executes memory commands, should enforce the same rule by rejecting a `delete` whose `path` is the root and a `rename` whose `old_path` is the root. This input is one to turn down:

```json
{
  "command": "rename",
  "old_path": "/memories",
  "new_path": "/memories/backup"
}
```